**Sent a message and a tool result to the same Managed Agents session. Only one has `processed_at`. Why the mismatch?**

*The result came back stamped, and the message came back blank.*

The two events take different paths. Claude Managed Agents (beta) sets `processed_at` when an event finishes processing. Your `user.message` is queued behind earlier events, so its timestamp stays empty until it has been processed.

Three event types skip that wait: `user.define_outcome`, `user.custom_tool_result`, and `user.tool_result`. They are processed on receipt and echoed back with `processed_at` already filled in. Your tool result belongs to that group, which explains the stamp. For the other events you send, a blank value indicates that the event is still queued.